QA engineer Rafael sends "Check this project for security issues" to an agent built with the Claude Agent SDK and gets a plausible report. He can't tell whether Claude followed the team's saved instructions or improvised. Those instructions are an Agent Skill called `security-check`, stored in `.claude/skills/security-check/SKILL.md`, and the message stream reveals whether Claude used it.

When Claude invokes a skill, the stream shows a Skill tool use, followed by the tool calls made while running it. For this security check, those are Read calls on the project files, and the run ends with a `success` result containing the findings. Rafael prints every message in Python and looks for that sequence, where `options` is his `ClaudeAgentOptions`:

```python
async for message in query(prompt="Check this project for security issues", options=options):
    print(message)
```